**A zero cost on the final Agent SDK result**

A cost of zero on the last result message of a Claude Agent SDK `query()` call doesn't prove that nothing was spent, since the final result of a session crash may have the cost zeroed. Error results otherwise report it, just as success results do. One call may also produce several results, each with the running total at that point. For these reasons, TypeScript and Python apps should keep the most recent nonzero `total_cost_usd`, remembering that it's a client-side estimate and that a `/clear` in streaming input mode restarts it.